`deskshareParams` is the Zoom plugin's example configuration for Zoom RTMS screen share of static slides: JPG, HD, 1 fps. Screen share supports the codecs JPG (5), PNG (6) and H.264 (7), and the resolutions SD (1), HD 720p (2), FHD 1080p (3) and QHD 2K (4). The plugin for Claude gives 1-5 fps for static content and 15-30 fps for animations.

```javascript
const deskshareParams = {
  codec: 5,         // JPG (good for static slides)
  resolution: 2,    // HD
  fps: 1            // Low FPS for slides
};
```